Present a JWT with 10 minutes left to a federation rule that allows 3,600 seconds, and the Claude API access token you get back lasts 20 minutes. Present one with 15 seconds left, and the token lasts 60 seconds, the minimum, instead of 30. The doubling keeps the gap small between the end of the upstream identity and the end of the Anthropic token derived from it. This is the twice-the-remaining-lifetime cap in Workload Identity Federation.